**Zoho Analytics Cloud in the Claude Marketplace**

Zoho Analytics Cloud is one of the entries in the Claude marketplace, found at claude.com/marketplace/plugins/zohoanalytics. The entry opens with a one-sentence summary: "Zoho Analytics MCP Server lets AI assistants query and analyze business data using natural language." Natural language here means ordinary wording, the kind a person uses when asking a question. Below the summary, the listing speaks of the Zoho Analytics MCP connector and says that it enables AI assistants to interact with business data and analytics in that same way.

Two further statements set out the connector's scope. The first concerns reach. According to the listing, the connector can access reports, dashboards, tables and data across connected data sources. The word "connected" marks the extent of that claim, since the data in question sits in data sources that have been connected.

The second statement concerns action, and it carries a condition. The listing says that the connector can query, analyze and manage data and analytics resources "with the required permissions." Querying, analyzing and managing all fall under that phrase, so none of the three is described as unconditional. Managing is the verb that goes beyond the opening summary, which mentions only querying and analyzing.

These descriptions are the listing's own claims about the product. The page also carries an "Add to Claude" link, which opens in a new tab.